A stationery retailer is trialling a greeting-card verse writer for one season and must decide afterward whether it earns its keep. The developer's idea is to prefix every log entry with "cards" and add up tokens later, since the shop's other Claude API features share the same organization.

Creating a Claude Platform workspace for the verse writer is simpler. A workspace for a specific project or product lets its usage and costs be tracked separately, while billing and administration stay centralized. A Developer API key scoped to that workspace can only access resources within it, and the Usage and Cost Analytics API reports consumption by workspace.

The name should show the purpose, in the style of "Production - Customer Chatbot" or "Dev - Internal Tools". For this trial, "Production - Card Verses" tells a colleague both the environment and the product.